A developer extending a post-earnings agent assumes that the component reading the call transcript could also look up market data or save a summary file. He opens its configuration and finds that it can do neither.

That is the design of `transcript-reader` in the Earnings Reviewer managed-agent template from Anthropic's `anthropics/financial-services` repository. The template treats transcripts and press releases as untrusted, and `transcript-reader` is the only one of its three tiers that touches them. Its access is kept narrow for that role: it has the `Read` and `Grep` tools only, and it has no connectors. What it passes back is JSON that is capped in length and validated against a schema. The FactSet and Daloopa connectors belong to the `model-updater`/Orchestrator tier, and the `Write` and `Edit` tools belong to `note-writer`.